Settings > Memory is where staff switch on memory in Claude when their organization's AI use policy says memory is on. With it enabled, Claude keeps the organization's context between chats. Claude Academy's example nonprofit policy, written for the fictional Riverbend Community Services, gives staff this instruction in the paragraph about tools: "Memory: on. Switch it on under Settings > Memory so Claude keeps Riverbend's context between chats."